**What If the Steward Built This: an overview**

What If the Steward Built This is a plugin in the Claude marketplace on claude.com. Its author is Lex from SigmaStudioz, and it contains a single skill whose name matches the plugin's: `what-if-the-steward-built-this`.

The marketplace listing sets out the plugin's approach in three parts. A team should build on what only that team has. It should guard the core. It should also make its work outlive any one person, vendor or copy.

The included skill applies this approach to a particular class of decision. According to the listing, it is for succession decisions and vendor access decisions, specifically those that could leave a team unable to run a critical process itself. The listing gives a case for loading the skill: the only person who knows a workflow is leaving.

These decisions line up with the third part of the approach. A succession decision concerns dependence on one person, and a vendor access decision concerns dependence on an outside provider. The risk that the skill's description names for both is the same, which is that the team loses the ability to run the process on its own. Person and vendor are two of the three things that the listing says the work should outlive, and a copy is the third.